**First time doing this, and I'd rather avoid the terminal. Can the whole ZDR request be made in the Amazon Bedrock console?**

It can, provided that you are the admin who accepts the terms. Sign in to the AWS account and open **Trusted access programs**. On the **Zero Data Retention for Platforms** card, click **Request access**. Next click **Generate token**, copy the application token, and click **Continue to Anthropic**. AWS opens the Anthropic Verification Portal, where you paste the token when asked and click **Continue**.

Switch to the AWS CLI if the page doesn't show the program or the **Request access** button, or if the **Opt in** button is missing at the later opt-in step. The CLI is also the route for zero data retention (ZDR) when you have many accounts or the admin is someone else.